**Questions about risk when migrating Managed Agents sandbox calls**

These answers concern Claude Managed Agents (beta), where the Claude API rejects some calls from code in a `limited` cloud sandbox and developers move those calls elsewhere.

*Can a sandbox script rotate a vault credential by archiving the old one first?*
It should not. Once an archive or delete call on a vault or vault credential succeeds, the old vault credential is unusable for good, whether or not the call saving its replacement goes through. Save vault credentials from your own machine, CI or servers.

*What is the danger in trusting another organization?*
Adding an organization to the trusted list lets its API keys and access tokens work in your sandboxes. Malicious code there can then send your data to that organization. Add one only if you would trust it with everything your sandboxes contain.

*Whose settings govern calls made with a trusted organization's credentials?*
That organization's data retention, encryption and region settings do. Your agent's tool settings, approvals and budget don't reach those calls.

*Would a key from our own organization keep those controls in force?*
No. Tool settings, approvals and budget also don't apply when sandbox code calls the API with an API key or access token from the organization that runs the session. For that reason, such a credential must not stand in for another organization's key.

*What does the agent use when it needs an API result mid-session?*
It uses a custom tool with a narrow purpose. Your application runs the tool, checks its input and makes the Claude API call outside the sandbox.